The **Linked accounts** page of Anthropic's Verification Portal is where a linked cloud account is refreshed. Open the account there and click **Refresh**, which verifies the account again and links its new Claude Platform organization to yours, a link that you can't undo yourself. The button appears only for an AWS account or Google Cloud project that was linked with the steps in "Link a cloud account".